Checking tomorrow's calendar, drafting a reply to an email and finding an address among one's contacts are three tasks that Fastmail says Claude can perform on a user's real Fastmail account. The condition is that Claude has been pointed at the Fastmail MCP server, which appears in the Claude marketplace. MCP here means the open standard through which AI clients reach outside data and tools.